`ZoomMtg.getAttendeeslist({})` and `ZoomMtg.getCurrentUser()` are post-join operations in Zoom Meeting SDK Web Client View, the full-page Zoom meeting interface. The Zoom plugin's example runs both inside the `success` callback of `ZoomMtg.join()`. The success callback of `getCurrentUser()` exposes the user at `res.result.currentUser`:

```javascript
ZoomMtg.getAttendeeslist({});
ZoomMtg.getCurrentUser({
  success: (res) => console.log('Current user:', res.result.currentUser)
});
```